Suppose an administrator of Claude Desktop on 3P allowed tasks to run without approval prompts, users opened several tasks that way, and the administrator now wants those open tasks out of the **Skip all approvals** mode (bypass permissions mode). Deleting the setting is the wrong move for this goal. The administrator keeps the managed-configuration key `skipApprovalsEnabled` in place and writes `false` as its value.